**It's my own bucket, so I assume I can add a cleanup rule to the S3 lifecycle configuration we use for Claude's Enterprise Frontier Safeguards. Any harm?**

Yes, it breaks the checks. The lifecycle rules on a customer-held Amazon S3 bucket for Enterprise Frontier Safeguards (EFS) on Claude Platform must be kept as the Terraform setup file writes them. A bucket that adds an expiry rule fails "Test setup" in the Claude Console or a later check, and so does a bucket that lacks one of the required rules. "Test setup" and the later checks read the bucket's configuration.

Expiry periods change through the file's variables instead. On a later apply you may change `review_expiry_days`, and you may change `transcripts_expiry_days` if Anthropic gives you another number.